Visitors to your login page will see a Claude sign-in button that doesn't work for them if you deploy it to everyone while the OAuth app's **Who can link** setting, on the Claude Console **Settings** tab, reads **Test users only**. Prevent this ahead of deployment by limiting the button to testers, with a cookie check for instance, and verifying that the page identifies the tester's browser. The testing account's email also belongs in the **Test users** list. These steps prepare a test of sign-up from your connector, which is in beta.